A team running a travel-booking assistant sees some checkouts take far too long. Their monitoring dashboard shows one long unexplained gap wherever the app talks to Claude, and someone has started wrapping every call in hand-written timers.

OpenTelemetry tracing in the Anthropic SDK fits this problem. A span is a record of one operation, and a trace is a group of related spans. The SDK can emit one span for each request that it sends, and one for each tool use that the SDK's tool runner runs. A flight-search tool executed by the tool runner therefore gets a span of its own, separate from the Claude requests around it.

These spans appear in the team's observability platform nested inside the application's own traces, so they sit within the checkout trace. To begin, the team upgrades to the latest Anthropic SDK and registers a tracer provider, the OpenTelemetry object that creates spans.